**Q: Our chat backend already has a retry layer that I've maintained for years. Can it deal with Claude API refusals, or must I adopt server-side fallback or the SDK middleware?**

Your own layer can do it. Claude Platform offers server-side fallback and client-side middleware, but writing the retry yourself is also an option. Your code first detects the refusal, meaning that the model declined the request. It then sends that request to a second model and leaves the conversation on the second model from then on. Anthropic's example "Retrying a refused request on another model" shows this pattern.

Take care if the refused request used fast mode (`speed: "fast"`). Deleting `speed` makes the retry run at standard speed. Keep the field only when you have fast mode on the second model, along with any beta that it needs.